One setup script has to prepare two codebases for an electric-scooter charging network: a Go dispatcher and a Rust telemetry collector. Both will ask Claude, through Azure, to turn fault codes into readable notes for technicians.

Anthropic's SDKs support Claude in Microsoft Foundry in both languages. Go fetches a `foundry` package, while Rust turns on a `foundry` feature of the `anthropic` crate and adds Tokio.

```bash
# Go
go get github.com/anthropics/anthropic-sdk-go/v2/foundry

# Rust
cargo add anthropic --features foundry
cargo add tokio --features macros,rt-multi-thread
```

Authenticating with Microsoft Entra ID calls for the Azure Identity library as well. Go needs one more package. Rust adds three crates, including `anyhow`.

```bash
# Go
go get github.com/Azure/azure-sdk-for-go/sdk/azidentity

# Rust
cargo add anyhow azure_core azure_identity
```

The developer puts the second block behind a switch, since only Entra ID setups need it.